**A vouched fork commit whose check still hasn't passed**

A maintainer read a fork's change, commented `@claude approvals rerun` with the latest commit's full SHA, and classifiers ran, yet the check hasn't passed. The missing step can be an approval. That comment vouched for the commit, which lets classifiers run for it. When observe mode isn't in use and a rule covers a changed file, someone with write access other than the opener also has to approve. Claude Approvals keeps these two steps, vouching and approving, separate.